Workspaces, workspace members and external keys (`anthropic_workspace`, `anthropic_workspace_member`, `anthropic_external_key`) are set apart from the other main organization types in the beta `anthropics/anthropic` Terraform provider by the credentials that reach them on the Claude API. Service account and federation types call for a credential with the `org:admin` scope. The first three types, and none of the service account or federation types, can also be managed with an Admin API key.